Tax season is over, and an accounting practice on Claude Enterprise wants to undo the individual Claude caps it gave its preparers in January. A developer drafts a loop that removes them all, assuming everyone will drop back to some sensible default.

In the Spend Limits API, an individual cap is a per-user override, and `DELETE /v1/organizations/spend_limits/{spend_limit_id}` clears it, given an Enterprise Admin API key with `write:spend_limits`. The member then returns to the spend limit they inherit from their group, their seat tier or the organization-wide default.

The assumption fails in one case: when no inherited limit exists, deleting the override leaves that member with unlimited spend. Before running the loop, the developer should make sure the preparers have a limit to fall back on. Afterwards, `GET /v1/organizations/spend_limits/effective` shows each member's resolved limit and its `source`.